Because the complete wording of each alert has already been written to the outbox file, repeating it in the final reply is something the StockPilot workshop tells Claude to avoid. Once a batch has gone out, the response is limited to a short confirmation and a compact table showing three things per item: SKU, on-hand quantity and days of cover. The sample confirmation reads "✓ 10 alerts sent to ops — see outbox". This instruction belongs to the notify-templates skill.